The banner "This is a beta tunnel" marks a Claude Enterprise MCP tunnel that runs Helm chart 2 or earlier, or the research preview's Docker Compose file. It appears on the tunnel's page in **Organization settings > Tunnels**. Such a tunnel is replaced with a new one and isn't upgraded in place. The banner is what decides this. For this case, for `3.0.0-alpha` charts and for tunnels upgraded from alpha, choose the path by the banner or token and not by the **Beta** badge.